**PR review: preparing a Core Maintainer-sponsored MCP SEP**

An author wants formal review of a SEP (a numbered Model Context Protocol proposal) and asks a colleague to check the draft description against SEP-3398, the MCP release cycle proposal accepted on 2026-10-14.

```markdown
Location: my fork only, no upstream PR yet
Sponsor: Core Maintainers
Working Group approval: pending, blocking submission
Notes: expecting a faster review track
```

**Comment on "Location".** A fork alone is not enough. Both sponsorship paths need a canonical SEP PR in the main MCP repository ahead of queue submission for formal review. Use a placeholder number until the PR supplies the SEP number, per SEP-1850. A proposal sponsored by the Core Maintainer (CM) group may begin directly in the main repository, whereas a Working Group (WG)-sponsored PR would link to its WG review and approval.

**Comment on "Sponsor".** Name a person. The field identifies the Maintainer or CM who acts for the sponsoring group and handles status, labels and implementation tracking. Here that is the CM whom the group designated. On the WG path a qualified WG lead could fill it.

**Comment on "Working Group approval".** This does not block you, as CM group sponsorship needs no separate WG approval. The designated CM records the sponsorship decision, consults the relevant WGs and submits the ready SEP to the review queue. The PR must show the group's decision and the consultation with affected WGs, and both are missing.

**Comment on "Notes".** Remove this. Queue, review schedule and acceptance requirements match those for WG-sponsored SEPs. When the SEP is selected for discussion, the release manager invites the designated CM and all authors to the CM meeting.